**Working out which Enterprise plan an organization has**

Marcus took over Claude administration at an architecture firm, and his predecessor left no notes. A friend at another company described a setup with one kind of seat, which doesn't match what Marcus sees on his screen.

The place to check is Organization settings > Members. If Standard and Premium seats appear there, the firm is on an older seat-based Claude Enterprise plan, whose billing structure differs from the current usage-based model. Marcus finds both labels, which settles the question.

Standard and Premium are legacy seat types. They apply only to organizations provisioned with them before the transition to usage-based billing, and new Enterprise contracts can no longer include them. A company that recently signed a new Enterprise contract uses the single Enterprise seat, which would explain the friend's description.